**The Installed tab in Claude Code's `/plugin` panel**

The **Installed** tab belongs to the `/plugin` panel in a Claude Code session. It lists your plugins, the packages that add skills, agents, hooks, and MCP servers to Claude Code, and gives each one actions to enable, disable, update, or uninstall it. To reach the tab, run `/plugin` and press **Tab**. Three subcommands also open the panel so that you can make the matching change there: `/plugin enable`, `/plugin disable`, and `/plugin uninstall`.